**Submitting connectors together with an OAuth app**

To let Anthropic enable the **Continue with Claude** sign-up dialog box (beta) the moment your OAuth app is approved, send the connectors along when you publish the app for review. As many as 10 can go, provided their servers use that app's client ID, and the Claude Console submits them immediately after the app itself. The selection is made under **Include your connectors**, which the publishing dialog box might show.